**Should a Claude agent's `tests.json` hold only per-test entries, or totals too?**

It can hold both. This example of state tracking across context windows gives each test an `id`, a `name`, and a `status`, then adds summary counts at the top level:

```json
{
  "tests": [
    { "id": 1, "name": "authentication_flow", "status": "passing" },
    { "id": 2, "name": "user_management", "status": "failing" },
    { "id": 3, "name": "api_endpoints", "status": "not_started" }
  ],
  "total": 200,
  "passing": 150,
  "failing": 25,
  "not_started": 25
}
```

The three counts mirror the three statuses, and 150 passing, 25 failing, and 25 not started add up to the total of 200. A structured format like this makes the schema explicit to Claude when it tracks test results on a long task.